**`CLAUDE_GATEWAY_ALLOW_LOOPBACK`**

`CLAUDE_GATEWAY_ALLOW_LOOPBACK=1`, set in the Claude apps gateway's environment, lets the gateway export telemetry to a collector on its own loopback interface. That is the one exception to the rule that every `telemetry.forward_to` URL uses `https://`. Without the variable, the result depends on how the address is written. `http://localhost:<port>` passes config validation, but the gateway's SSRF (server-side request forgery) guard blocks every export with `ECONNREFUSED_SSRF`. `http://127.0.0.1:<port>` and `http://[::1]:<port>` make the gateway fail at boot.